Prompt injection in web content and the actions that Claude takes in a browser are checked by different mechanisms. Probes screen the web content for injection, while a safety classifier validates every action ahead of its being performed. Anthropic stated that the probes are separate from the classifier, and it named both as part of Claude in Chrome in the announcement that the product had left beta.